On a fresh machine with no `ANTHROPIC_PROFILE` and nothing recorded on disk, the active profile name (the name of the configuration file that the Claude SDK and `ant` CLI pick) falls back to `default`. Running `ant auth login` there creates the missing one-line file that ranks ahead of this fallback, and a later login that names a profile writes the file again. It sits in the Anthropic configuration directory and is called `active_config`.